**Change request: bump Opus and Sonnet versions on Microsoft Foundry (hosted on Azure)**

*Requested change.* Move the assistant's two models up one version: Claude Opus 5.5 to Claude Opus 5.6, and Claude Sonnet 5.5 to Claude Sonnet 5.6.

*Dependency.* The assistant has its own retry for refusals and uses fallback credit, a beta feature of the Messages API. It places the refusal's `fallback_credit_token` on a retry to the other model, which lowers that retry's cost.

*Assessment.* Microsoft Foundry (hosted on Azure) supports fallback credit, in beta, for these models:

- Opus: Claude Opus 5.5 and Claude Opus 5
- Sonnet: Claude Sonnet 5.6 and Claude Sonnet 5.5

The Sonnet upgrade lands on a listed model. The Opus upgrade does not, because Claude Opus 5.6 is missing from this offering's list.

*Outcome.* Partly approved. Adopt Claude Sonnet 5.6 and keep Claude Opus 5.5.

*Header.* No edit is needed. The assistant sends `fallback-credit-2026-07-01` on the first request and again on the retry, and it must keep doing both. The same codebase also runs on other clouds, and this one value is listed for every supported platform, so it remains a single shared constant.

*Verification after rollout.* Inspect the `usage` object of a retried request. A credit that applied includes this field:

```json
"fallback_credit": { "status": { "type": "redeemed" } }
```

With that status, the credited tokens have moved from `cache_creation_input_tokens` to `cache_read_input_tokens`.